**We have a sandbox project on Google Cloud where our own engineers experiment with Claude. No customers, no user profile IDs. Link it for completeness?**

There's no need. On Claude Models on Google Cloud (Google managed) and Amazon Bedrock, linking is for the projects and accounts that send requests with user profile IDs, the identifiers for your end customers. Link each of those. Your own usage belongs in a separate project or account, which doesn't have to be linked, and your sandbox already fits that description.

For the customer-facing ones, link only to the Anthropic organization that creates your user profiles. Linking for completeness also has a cost: you can't unlink an account or project yourself, and linking can change the access it has.